**Our config file stores limits in whole dollars. Can I feed that number straight into the Claude Managed Agents budget amount in the Rust SDK?**

Convert it first. A Managed Agents (beta) budget amount is counted in cents, so a dollar figure passed through unchanged gives a cap one hundred times smaller than you intended. For a $25.00 limit the string is `"2500"`, and for a $5 limit it is `"500"`:

```rust
let twenty_five = BetaMonetaryAmount::builder().amount("2500").currency(BetaCurrency::Usd).build();
let five = BetaMonetaryAmount::builder().amount("500").currency(BetaCurrency::Usd).build();
```

Multiply the dollar value by 100 and pass the result to `.amount(...)` as a string. The finished value goes into `BetaManagedAgentsBudget::limit(...)` at session creation.